Priya maintains a booking service and spends most of her day writing code with a coding agent. Her manager has asked her to take on security work as well, and she would rather not leave the agent for a separate tool every time she needs to check for weaknesses or patch one.

AWS Continuum is a plugin listed on the Claude marketplace that fits this need. Its listing says it lets users discover, prioritize, validate, and remediate security risks "right from your coding agent." Those four steps cover finding risks, ranking them, confirming them, and fixing them. The stated scope is the software development lifecycle, meaning the stages through which software is built and maintained, rather than a single stage.

Priya can find the plugin at claude.com/marketplace/plugins/aws-continuum.